A developer who is unsure whether a Model Context Protocol (MCP) server should expose many API endpoints or a set of specialized workflow tools should favor comprehensive API coverage. Broad coverage lets agents compose operations flexibly, though workflow tools can be handier for particular tasks, so the general aim is a balance of the two. Results depend on the client, since higher-level workflows suit some clients while code execution that combines basic tools benefits others. This guidance comes from the mcp-builder skill in Anthropic's anthropics/skills repository.